**Server or client: where a Claude API conversation gets shortened**

An agent's history can shrink in two places. The Claude API can shorten it on the server, through context editing (clearing old tool uses or thinking) or compaction (summarizing and continuing). The application can also shorten it before sending, through client-side pruning, which collapses bulky tool results into one-line extracts when a work phase completes.

The location matters on models that run the preserved-thinking check, which Anthropic's Preserved thinking page lists. The check compares the conversation as it was sent. A clearing done by the server therefore does not register as an edit, while an identical trim made in application code does. Because a client-side prune rewrites earlier turns, it invalidates every thinking block that follows, and Anthropic's migration guidance lists this case as having no workaround. On these models, a developer sizes tool results and images before the first request that carries them and leaves later removal to context editing or compaction.

Models that do not run the check place no such limit on pruning, and natural phase boundaries are the time to do it. The remaining concern is the prompt cache. If the message array stays byte-identical from one prune to the next, each prune costs a single cold cache miss. If the client keeps adjusting old messages, it pays a new miss on every turn.

Server-side context editing has a cache cost of its own, since each clearing pass rewrites the cached conversation. A high trigger keeps clears infrequent, and a few large batches are better than clearing each turn. The `clear_at_least` parameter sets the minimum that a clear must remove, so a clear too small to justify the cache write is skipped.